Registration for a city marathon opens in January 2027, and the race is held that November. The volunteer who built the runners' question-answering bot dreads a forced model change in the middle of training season.

The availability details for Claude Sonnet 5.6 settle the worry. The model was released on December 21, 2026, and its status is Active (latest). Its retirement is set for not sooner than December 21, 2027, one year after release. The whole period from January to November 2027 falls before that date, so she builds on `claude-sonnet-5-6` through the Claude API.

"Not sooner than" names the earliest possible retirement. It doesn't announce a shutdown on that day, and it gives no assurance beyond it. Since the next race cycle begins in January 2028, past that date, she schedules a check of the model's status for the week after the 2027 race.